**Decision guide: how the Clinical Trial Forecast integrator treats numbers and earlier facts**

In the Clinical Trial Forecast skill (GitHub repository anthropics/life-sciences), the prompt `prompts/integrator.md` directs an agent that folds new research answers into a written synthesis for one report section. Every research answer file closes with a "Number check", written by an independent checker. The agent's choices follow these cases.

**The Number check says CORRECTED.** The corrected value goes into the synthesis. The original figure is either dropped or flagged.

**The Number check calls a number unverifiable.** The number is still carried forward, with the mark "(unverified)" attached.

**Any number at all.** Its primary citation stays with it.

**A statistic supports a conclusion.** Values of n/N, means, standard deviations and confidence intervals are kept exactly. The prompt also says: "Do not invent facts."

**A fact was established in the previous version, and no new source contradicts it.** Both the fact and its citation are preserved in the rewrite.

**A new source contradicts an earlier fact.** This is the one exception to preserving it, and the synthesis has to say explicitly that the contradiction exists.

**The report section feeds a quantitative model.** The synthesis then ends with a table titled "Quantities for the model". Its five columns are quantity, best estimate, plausible range, basis/citations and confidence. The prompt asks for this table only in that case.